**Q: Our OAuth product, which isn't Keycloak, has no way to inspect a custom `typ` header. Can we go live with the other checks and add that one later?**

Not for workload authorization grants, the JWTs that a self-hosted Claude Managed Agents deployment signs and trades for access tokens. An authorization server that can't make one of the required checks must not accept grants. The same holds when the authorization server or the MCP server serves several tenants.

In either case, the first move is to have the deployment's operator ask their Anthropic account team. Keycloak is the single exception to the rule about missing checks, because a dedicated setup guide makes up for the ones it lacks.